**`retires_at` in the Claude API List Models response**

`retires_at` is a field on every model object returned by `GET /v1/models`, the Claude API's List Models endpoint. It holds an RFC 3339 datetime string giving the date on which the model is currently scheduled to retire. That date is provisional, because the schedule can be revised up until retirement happens. The field is `null` in two situations: while the model's `lifecycle` is `active`, and while no retirement has been scheduled. A past date on a `deprecated` model signals an overdue retirement, so `lifecycle` is the field that confirms a model is retired.